# Case Study: A File-Editing Agent Outgrows Its Defaults

A team runs a coding agent on Claude Opus 5.6 through the Claude API's Python SDK. The agent edits files with `str_replace_based_edit_tool` and looks up library documentation with `web_search`. They enabled the beta context editing feature with tool result clearing (`clear_tool_uses_20250919`) and left every option at its default. Three observations led them to revise the configuration.

First, clearing began later than they wanted. The `trigger` option defaults to 100,000 input tokens, and clearing starts only when the prompt exceeds it. They lowered it to 30,000. Counting in `tool_uses` was also available, but their concern was prompt size.

Second, early search results disappeared although later steps still depended on them. Nothing is excluded by default. Adding `web_search` to `exclude_tools` means that tool's uses and results are never cleared, at the price of the context that they continue to occupy.

Third, old edit calls with long parameters stayed in the prompt after their results were gone. This follows from `clear_tool_inputs` defaulting to `false`, which clears results and leaves Claude's original tool calls visible. The team switched it on so that parameters are cleared as well.

```python
context_management = {
    "edits": [
        {
            "type": "clear_tool_uses_20250919",
            "trigger": {"type": "input_tokens", "value": 30000},
            "exclude_tools": ["web_search"],
            "clear_tool_inputs": True,
        }
    ]
}
```

This object is passed to `client.beta.messages.create` together with `betas=["context-management-2025-06-27"]`. The team left the strategy's two remaining options, `keep` and `clear_at_least`, untouched. They also recorded a limit for future tools: if the application answers a tool call with `status: "running"`, no option clears that call or its results, including `clear_tool_inputs`.